**Reaching the ZDR terms through the Claude Console on a cloud platform**

An admin who must accept the Platform Zero Data Retention terms for an organization on Claude Models on Google Cloud (Anthropic managed) starts by opening the Claude Console from Google Cloud. On Claude Platform on AWS, the console sign-in starts from AWS and requires the **Admin** role. Both routes then converge on the Grants or Programs page, where the admin clicks **Open Verification Portal**.